**Q: Where do the next-steps suggestions come from, and is generating them after every turn expensive?**

They come from a fork of your session. On the `turn.complete` hook, the next-steps plugin (in the anthropics/claude-plugins-community repository) calls `$.model.fork` and asks the forked session for likely next prompts. The plugin's README puts the cost at about one short reply, because the fork shares the session's prompt cache. It also doesn't suggest after every answer: the `minAnswerChars` option, which defaults to `80`, skips suggestions after answers shorter than that value.